**Where `HTTPS_PROXY`, `HTTP_PROXY` and `NO_PROXY` come from in a session**

A single proxy address in both `HTTPS_PROXY` and `HTTP_PROXY`, with `NO_PROXY` holding `localhost,127.0.0.1,::1,.local`, is the result of a lookup made at session start. By default, the Claude Desktop on 3P app asks the operating system for the proxy that covers the inference endpoint: a gateway URL, or the Amazon Bedrock, Microsoft Foundry or Google Cloud's Agent Platform endpoint. The recipient of these variables is the agent (the Claude Code engine), which depends on the app because it never reads the OS settings on its own. SOCKS proxies are not passed along.